Assuming that cached input always costs a tenth of base input overstates the bill on eight Claude models. Reused tokens cost one twentieth of base input (0.05x) on Claude Opus 5.6, Opus 5.5, Sonnet 5.6 and Sonnet 5.5. They cost one fortieth (0.025x) on Claude Fable 5.2, Mythos 5.2, Fable 5.1 and Mythos 5.1. One tenth (0.1x) is the standard figure and applies to all remaining models, Claude Haiku 4.5 among them. These ratios are the cache read multipliers of prompt caching.